**So if the demand letter cites a statute, checking that citation is still on me as the lawyer?**

Yes. In the merit assessment of the `/demand-received` skill, part of the litigation-legal plugin in Anthropic's claude-for-legal repository, Claude considers whether the provisions and statutes that the sender cites are actually applicable. The skill then sets a limit: "Flag cites for user verification — do not attempt to validate law autonomously." Claude is to mark the letter's citations for you to verify. This fits the plugin's general stance that each output is a draft and that a lawyer reviews, verifies and decides.